**Where to look for a failed Zoom GraphQL query**

A 200 status does not show that a query succeeded when the target is `https://api.zoom.us/graphql`. To detect a failure, parse the JSON body and check it for an `errors` array, because that is where problems are reported. The partner-built Zoom plugin in Anthropic's knowledge-work-plugins repository states in its GraphQL reference that HTTP 200 is the status always returned by the Zoom GraphQL API, which is in beta.